**Approved formula, projected cost and measured cost**

The approved formula for a Claude app's eval, `N cases × R reps × C`, fixes what gets run: exactly N cases with exactly R repetitions each, where C is the cost per case. Altering N or R means the estimate has to be redone and presented again. The total from the formula is only the projected cost. After the full run completes, the measured cost replaces the projected one in every place where it was written down.